**My code executes the function and replies every single time it sees `agent.custom_tool_use` in a Managed Agents session. That's the contract, right?**

Not quite, because there is a field to check first. In Claude Managed Agents, `agent.custom_tool_use` means the agent invoked a custom tool, one whose calls your client runs and answers. The event has an `evaluated_permission` field, and you read it to see whether to run the call and send a result.

When the call is one to run, execute it and provide the output as a `user.custom_tool_result` event through `POST /v1/sessions/{id}/events`. Change your handler so that it inspects `evaluated_permission` before executing anything, since the event's arrival alone does not settle whether you should act.